Six near-identical helpers clutter a craft brewery's account. Whenever a seasonal beer needed label text in a different voice, the developer copied the regular label-writing agent, edited its instructions, ran it once and left the copy behind.

Claude Managed Agents (beta `managed-agents-2026-04-01`) covers one-off changes without duplicates. An agent's `model`, `system` prompt and `tools` are normally set on `POST /v1/agents`. A session, which is a run started with `POST /v1/sessions`, can override them when its `agent` field uses the `agent_with_overrides` form.

The override holds for that session only. The pumpkin-ale run gets its playful `system` prompt, and the change does not carry over to the next session started from the same agent. One condition stays in place: the session still needs an agent that already exists, so the regular label writer has to be created first.